**Turning a set of people into query inputs**

Chat and project queries in the Claude Compliance API can be fed `user_...` IDs, so a set of people drawn from records kept outside Claude has to be matched to those IDs first. Pull the user lists for the relevant organization or organizations, keep the entries that match the external records, and pass their IDs on to the queries. That sequence is the typical eDiscovery flow, and its user lists come from the List organization users endpoint.